`--from-pr` is a Claude Code flag that resumes sessions linked to a specific GitHub pull request (PR). It identifies the PR by either its number or its URL, and it was added in version 2.1.27 of Anthropic's agentic coding tool. From that version on, sessions are also linked to PRs automatically when the PR is created via `gh pr create`.